Fixes for a silent invalidator, a dynamic piece that changes the Claude API prompt prefix and defeats caching without an error, come in three forms. The first moves the piece after the last `cache_control` breakpoint, outside the cached prefix. The second makes it deterministic, as `sort_keys=True` does for Python's `json.dumps`. The third deletes it, which is appropriate when it isn't load-bearing, meaning that the prompt works without it. Content that the prompt really needs takes one of the first two routes.